Claude Managed Agents' own multiagent orchestration, type `multiagent_20261001`, hosted Anthropic's subagent coding measurement from October 21 to 23, 2026. Claude Opus 5.5 at `medium` effort acted as orchestrator. Its subagents were Claude Haiku 5.5 at `medium`, supplied by one predefined agent, and both inline agents and dynamic workflows were switched off. None of the agents used the platform's built-in tools. Each had two custom ones, a shell and a file editor, which ran in a sandbox belonging to that attempt.